The staff at a small translation agency use an internal assistant that Jonas wrote in Python. They complain that it hits its usage limit in the middle of a job with no notice, and Jonas wants a heads-up banner plus a pause once the limit is reached.

The Python Agent SDK emits a `RateLimitEvent` whenever rate limit status changes, for example from `"allowed"` to `"allowed_warning"`. It serves both goals: an application can warn users before they hit a hard limit, and it can back off when the status is `"rejected"`. The status sits in the event's `rate_limit_info` field.

```python
def react(event):  # event is a RateLimitEvent
    status = event.rate_limit_info.status
    if status == "allowed_warning":
        print("Usage limit is close")
    elif status == "rejected":
        print("Limit hit, backing off")
```

Jonas calls `react` for each `RateLimitEvent` in his message loop.